Getter-based naming applies in the Claude Java SDK whenever a schema class for structured outputs (JSON responses that match a schema) pairs a `private` field with a `public` getter method. The SDK takes the name of the JSON schema property from the getter.

```java
static class Reading {
    private String myValue;

    public String getMyValue() {
        return myValue;
    }
}
```

`getMyValue()` gives the schema a property called `"myValue"`. If the method's name doesn't follow the usual getter convention, add Jackson's `@JsonProperty` annotation to the method.